Kenji is writing a client-side throttle for a chat service and wants it to read its ceilings at startup, replacing the constants that someone typed in months ago. He needs to know where the actual numbers live in the response.

In the Claude API's List Workspace Rate Limits response, each WorkspaceRateLimit entry in `data` has a `limits` array, and each item in it describes one limiter with four fields. `type` is the limiter type, for example `requests_per_minute` or `input_tokens_per_minute_cache_aware`. `value` is the workspace's number for that limiter, `org_limit` is the organization-level number for reference (or `null`), and `source` says where `value` comes from. An item has this shape, with made-up numbers:

```json
{
  "org_limit": 100,
  "source": { "type": "workspace" },
  "type": "requests_per_minute",
  "value": 50
}
```

Kenji matches on `type` and reads `value`. He sends `include_inherited=true`, since only overridden limiter types are listed by default.